**Timeline: what carries over between sessions in the claude-for-legal law-student plugin**

The law-student plugin from Anthropic's claude-for-legal repository keeps records that outlast a single sitting. The sequence below follows an illustrative student from setup to bar prep.

**At first run.** The student completes `/law-student:cold-start-interview`, which covers classes, bar jurisdiction, learning style and materials. The study profile is stored at `~/.claude/plugins/config/claude-for-legal/law-student/CLAUDE.md`.

**After an essay is graded.** The `/law-student:irac-practice` skill grades an IRAC essay on structure, issues, rules and analysis. Feedback for that one session is saved as `irac-sessions/[student]/[date]-[topic].md` inside the `law-student/` folder of the working directory.

**After a draft is reviewed.** Feedback on a piece of writing is saved in the parallel location `writing-feedback/[student]/[date]-[assignment].md`.

**As sessions accumulate.** Each of those two student folders also contains `tracker.md`, the file used for cross-session pattern tracking.

**When a default shows up.** The study profile is not static. If an output relied on a default that ought to be tuned, the skill says so. The student can respond by running setup again, by editing `CLAUDE.md` by hand, or by telling a skill to record a new position.

**During bar prep.** The plugin takes the weak subjects listed in that same `CLAUDE.md` profile and aims bar prep at them. The README is direct about the repetition: "It will keep coming back to them."